**What exactly does Anthropic help with when Claude runs through my Google Cloud project?** *First week on this team. We use Claude Models on Google Cloud (Anthropic managed), and I can't tell where Anthropic's part begins.*

Anthropic's part is Claude itself. The offering is the Claude API, operated by Anthropic and reached through your Google Cloud project, and Anthropic Support answers for that API. Its scope includes three things you are likely to meet early: the models, errors that the API returns, and rate limits.

To reach the team, start from https://support.claude.com/en/articles/9015913-how-to-get-support. Questions about your Google Cloud account, access, or billing fall outside that scope and belong to Google Cloud Support.